**Is there a safe direction to err in when setting how often my Claude ticket router checks for new tickets?**

Neither direction is free. In a pull-based integration, where your code fetches the latest tickets on a schedule and routes them as it fetches them, the pull frequency carries a cost at both ends. Check very often and you might make unnecessary calls to the support ticket system. Check rarely and routing might become overly slow, because a ticket is only routed at pull time and has to wait for the next scheduled run. Choosing the schedule therefore means weighing calls to the ticket system against the delay before a ticket is routed.